**Q: I was told the model grader and code grader scores in a Claude code-generation eval have to be split 50/50. Is that a fixed rule?**

No, the even split is just what a plain average produces. In an evaluation of prompts that make Claude write code, the model grader's score reflects content quality and the code grader's syntax score reflects technical correctness. Averaging them in Python gives the two equal weight:

```python
score = (model_score + syntax_score) / 2
```

You can adjust the weights according to what matters more for your specific use case. If output that parses is your main concern, let `syntax_score` count for more. If accuracy against the task matters most, let `model_score` count for more.